An architect has been asked to move a large desktop application to a different framework and wonders whether an agent could do the rewrite. JetBrains experiments with this using Claude Fable 5, according to CTO Vladislav Tankov in an August 2026 interview with Anthropic. He called long-running agentic-coding experimentation a popular use. In one step, JetBrains gives an agent running Claude Fable 5 specifications as text and images and has it implement sophisticated IDE-like apps. In another, the agent generates those specifications itself from an existing app. Joining the two lets JetBrains rewrite an app from one runtime, framework or language to another in what Tankov called a nearly black-box setup.